**What accompanies the result of an edit**

The outcome of a file edit doesn't go back to Claude alone. In a worked syntax-error fix using `claude-opus-5-6`, the follow-up request holds the conversation so far, then Claude's latest turn in full: the `text` block explaining the missing colon and the `tool_use` block asking for the replacement. The `tool_result` comes after those. The tool list stays as it was on the first request:

```python
tools=[{"type": "text_editor_20250728", "name": "str_replace_based_edit_tool"}]
```

All of it is passed to `client.messages.create` in the Python SDK, continuing a session with the Claude API text editor tool.